**Q: I need to define a struct for the create-vault response. Which fields should it have?**

Seven. In the Claude API's Managed Agents beta, `POST /v1/vaults` returns a `BetaManagedAgentsVault` object (a vault holds credentials for agents' sessions) with `type`, `id`, `archived_at`, `created_at`, `display_name`, `metadata` and `updated_at`. The `type` field is always `"vault"`. A sample 200 response:

```json
{
  "id": "vlt_011CZkZDLs7fYzm1hXNPeRjv",
  "archived_at": null,
  "created_at": "2026-03-15T10:00:00Z",
  "display_name": "Example vault",
  "metadata": {
    "environment": "production"
  },
  "type": "vault",
  "updated_at": "2026-03-15T10:00:00Z"
}
```

Make `archived_at` nullable, because it is either a date-time string or null. Treat `metadata` as a map with string values. The `id`, `display_name`, `created_at` and `updated_at` fields are strings.